Camera mode is one of the modes of the Zoom Apps SDK Layers API, and its reach is a single user's camera feed. An app in this mode overlays content on that user's video, and the other participants see the overlay on that user's video. The Zoom plugin's camera mode guide, in Anthropic's knowledge-work-plugins repository, contrasts this with immersive mode, which controls the entire meeting view instead of one person's feed.